**Quick one from someone calling this without an SDK: which Anthropic headers go on a List Memories request to Amazon Bedrock?**

List Memories, in the Claude API beta on Amazon Bedrock, accepts two Anthropic headers, and both are optional. `anthropic-version` is a string, and `anthropic-beta` is an array of beta names. Anthropic's example curl request sends these values:

```bash
-H 'anthropic-version: 2026-10-21' \
-H 'anthropic-beta: managed-agents-2026-04-01'
```

Neither header handles authentication. The same example signs the request with AWS SigV4 (AWS's request signing scheme) and adds an `x-amz-security-token` header holding the AWS session token.